**Which kinds of sensitive government data can go into Claude for Government, and what about ITAR?**

Anthropic says that FIPS 199 High Impact data and most CUI (Controlled Unclassified Information) can be processed in Claude for Government, which is FedRAMP High authorized. Note the word "most": the statement does not cover all CUI. ITAR-controlled data follows a different route. For it, Anthropic directs customers to use Claude through Amazon Bedrock in AWS GovCloud (US). In short, Claude for Government handles FIPS 199 High Impact data and most CUI, while Bedrock in AWS GovCloud (US) is Anthropic's stated path for ITAR-controlled data.